An "Operation not permitted" error from `ls ~/Library/Messages/chat.db` means that Full Disk Access is missing, and without that permission the server behind Claude Code's iMessage plugin cannot read chat.db. The remedy is found in System Settings → Privacy & Security → Full Disk Access, where the terminal is granted access (or the IDE, when Claude Code runs inside one). Running this `ls` test and giving that fix is the first step of the `/imessage:configure` skill.